The Skills directory in Claude is the part of the unified directory where users find skills and install them. It opens from Customize > Skills: click the "+" button, then choose "Browse skills." Each skill in the directory has an "Add" button, and clicking that button puts the skill in the user's skills list.